**Why is `OldestQueuedAt` an empty string in Go?**

*My Go dashboard for self-hosted Claude Managed Agents chokes parsing `OldestQueuedAt` because it's sometimes `""`. What does that mean?*

It means no item is in the queue. This field of the work queue stats (beta) holds the timestamp of the oldest item still queued, which covers items waiting to be claimed and items claimed but not yet acknowledged. You use it to see how long that item has waited.

With no such item, the raw `oldest_queued_at` value is `null`, and each SDK represents that its own way: `""` in Go, `None` in Python and Rust, `nil` in Ruby, and `Optional.empty()` in Java. Check for the empty case before parsing. The name also varies: `OldestQueuedAt` in C# and Go, `oldestQueuedAt` in Java and PHP.